Which entry should be revoked when a Claude Enterprise MCP tunnel lists both an outgoing and an incoming certificate authority (CA)? The one matching the old fingerprint in your records, and only after testing the tunnel with a tool call succeeds. This timing holds for a setup-created CA and for a CA and key you provided yourself. Acting early is costly, because an install left on a revoked CA fails its requests right away until you replace that CA or an Owner adds it back. An Owner performs the revocation in claude.ai under **Certificates**.